# How to Handle Claude API Errors with the Anthropic Python SDK

The Python SDK raises typed exceptions, so each kind of failure can get its own `except` clause. Wrap the call and list the specific exceptions first.

```python
import anthropic

client = anthropic.Anthropic()

try:
    response = client.messages.create(
        model="claude-opus-5-6",
        max_tokens=1024,
        messages=[{"role": "user", "content": "Hello"}],
    )
except anthropic.BadRequestError as e:
    print(f"Bad request: {e.message}")
except anthropic.AuthenticationError:
    print("Invalid API key")
except anthropic.PermissionDeniedError:
    print("API key lacks required permissions")
except anthropic.NotFoundError:
    print("Invalid model or endpoint")
except anthropic.RateLimitError as e:
    retry_after = int(e.response.headers.get("retry-after", "60"))
    print(f"Rate limited. Retry after {retry_after}s.")
except anthropic.APIStatusError as e:
    if e.status_code >= 500:
        print(f"Server error ({e.status_code}). Retry later.")
    else:
        print(f"API error: {e.message}")
except anthropic.APIConnectionError:
    print("Network error. Check internet connection.")
```

1. **Separate request faults from key faults.** `BadRequestError` signals a bad request and explains it in `e.message`. `AuthenticationError` means that the API key is invalid, and `PermissionDeniedError` means that the key lacks the required permissions.
2. **Check names on `NotFoundError`.** It points to an invalid model or endpoint.
3. **Let the response tell you how long to wait.** On `RateLimitError`, the `retry-after` header gives the delay in seconds. The code falls back to `"60"` when the header is absent and converts the value with `int()`.
4. **Catch the remaining API errors afterward.** `APIStatusError` sits below the specific clauses. An `e.status_code` of 500 or higher is a server error to retry later, and for anything else `e.message` describes the problem.
5. **Cover the network.** `APIConnectionError` reports a network failure, so the advice is to check the internet connection.